A small team runs a Claude agent that checks museum websites for changed opening hours. The job is mostly navigating and reading, and the team wants to trim the fixed input tokens on every request. One engineer proposes switching on every available browser ability just in case.

That choice moves the count in the wrong direction. The browser use tool, `browser_toolset_20260801`, is a set of member tools: 27 by default, plus four optional ones. The defaults add about 6,600 input tokens to a request, and turning on all four optional members adds around 880 more. To lower the number, the team can disable members it doesn't need through the toolset entry's `configs` field, where each key is a member name and the value accepts an `enabled` field. At least one member must remain enabled; otherwise the API returns an `invalid_request_error`.